**`$client->models->retrieve($id)` in the Claude API PHP SDK**

`$client->models->retrieve($id)` fetches one model by its ID in the Claude API PHP SDK, in contrast to `$client->models->list()`, which returns a page of models. The object that comes back has a `maxInputTokens` property, and that value is the model's context window. The example retrieves `claude-opus-5-6` and prints the property.

```php
$model = $client->models->retrieve('claude-opus-5-6');
echo $model->maxInputTokens, "\n";
```